**MCP connector submissions alongside a plugin**

The MCP connector submission in Anthropic's directory is the listing for a remote MCP server, and a developer who runs such a server should always make one. The rule holds even when a plugin bundle the developer is submitting already references the server. A plugin bundle is the listing for a plugin folder of skills, commands, agents, hooks, and MCP server references; the server itself gets its own connector submission.